Contributing from a fork brings limits to Claude's pull request work in Claude Code. With GitLab, Bitbucket, or Azure DevOps, the checks and comments on such a pull request are invisible to Claude, and the base must be given as an argument, as in `/ship upstream/main`. With GitHub, your clone needs a remote that points at the parent repository. Without push access to the parent, Claude's continuing work, called a watch, ends once someone else comments or reviews. These conditions apply to the `/ship` command.